A workspace can be covered by more than one telemetry destination in the Claude API, and removing one of them leaves the rest supplied with that workspace's spans. Only the removed destination is cut off: the API stops sending spans to it. This is how Delete a Telemetry Destination behaves, the endpoint reached with `DELETE /v1/organizations/telemetry_destinations/{destination_id}`.